The `token_lifetime_seconds` value in a Workload Identity Federation rule applies to what Anthropic's token exchange hands back: the access token used for Claude API calls. It has no bearing on the lifetime of the JWT-SVID, the SPIFFE identity token that the workload presents in the exchange. Application code does not need to renew the access token itself, because the Anthropic SDK refreshes it automatically.